**Tracking slow and failing simulator calls**

Developers keep telling Darius, a platform engineer, that Claude's iOS Simulator runs in Claude Desktop "sometimes hang or fail". He has only anecdotes and wants numbers.

Claude Code's OpenTelemetry event `claude_code.host.mobile_simulator.action`, available in Claude Code v2.1.213 or later, has three attributes for this, all with string values:

- `sdk_host.success` is `"true"` or `"false"`, taken from the tool call's final result.
- `sdk_host.duration_ms` is how long the call ran, in milliseconds.
- `sdk_host.error_type` is present when `sdk_host.success` is `"false"`.

Darius can chart durations and group failures by `sdk_host.error_type`. That field holds a short category such as `"no_device"` or `"tool_error"`, or the name of the error's type. It never holds the error's message, so it shows what kind of failure is common without giving the error's wording.